# Changing models in a back end that bills linked customers

A team whose product charges Claude API requests to customers through Linked billing plans to move from `claude-sonnet-4-6` to `claude-sonnet-5-5`. Both IDs are supported by the feature, which is in beta and belongs to Claude Platform OAuth.

## Step 1: confirm the model ID is supported

- **Opus:** `claude-opus-5-6`, `claude-opus-5-5`, `claude-opus-5`, `claude-opus-4-8`, `claude-opus-4-7`, `claude-opus-4-6`, `claude-opus-4-5-20251101`
- **Sonnet:** `claude-sonnet-5-6`, `claude-sonnet-5-5`, `claude-sonnet-5`, `claude-sonnet-4-6`
- **Haiku:** `claude-haiku-5-5`, `claude-haiku-4-5-20251001`
- **Fable:** `claude-fable-5-2`, `claude-fable-5-1`, `claude-fable-5`
- **Mythos:** `claude-mythos-5-2`, `claude-mythos-5-1`, `claude-mythos-5`, `claude-mythos-preview`

## Step 2: keep the billing pieces intact

Requests come from the app's operator service account, a non-human account in the developer's Claude organization. The `anthropic-user-profile-id` header names the user profile, the record that stands for the linked customer. That header does not pick the payer. This body fragment does:

```json
"billing_policy": { "bill_to": "user_profile" }
```

With `user_profile`, the linked customer pays. With `self`, the developer pays. A request that carries the profile header but has no `billing_policy` is also paid by the developer, so a rewrite that drops the field shifts the cost. A team can vary `bill_to` by request, for example covering trial features itself and charging the rest to the customer. That split is unavailable to an organization that Anthropic has limited to billing customers, since it can't pay for requests itself.

## Step 3: send the beta header where it's needed

The beta header value is `user-profiles-billing-2026-10-01`. Only requests that include `billing_policy` need it.

## Step 4: plan for change

Claude Platform OAuth is a prerelease Beta Service. Its endpoints, parameters and behavior can change during the beta, and it might not be suitable for production use.